Picture a Slack channel that already has its own Claude Tag `instructions`, and a Terraform resource that declares none. If you repoint the resource at that channel, the stored instructions are cleared, along with any other clearable setting that the configuration omits. This happens because changing the `slack` argument replaces the resource, and for a destination channel that's already set up the replacement acts as a first apply. Claude Tag's API is a beta that only Claude Enterprise organizations can use.